**Do I have to disable unwanted MCP tools one at a time?**

*Our MCP server keeps gaining tools. With the Claude API's MCP connector in Go, I was about to list every tool I don't want and switch each off. That list will go stale fast.*

Invert it and use allowlist mode. In the `BetaMCPToolsetParam`, set `Enabled: anthropic.Bool(false)` in `DefaultConfig`, then add an entry with `Enabled: anthropic.Bool(true)` to `Configs` for each tool you permit:

```go
{OfMCPToolset: &anthropic.BetaMCPToolsetParam{
    MCPServerName: "my-server",
    DefaultConfig: anthropic.BetaMCPToolDefaultConfigParam{Enabled: anthropic.Bool(false)},
    Configs: map[string]anthropic.BetaMCPToolConfigParam{
        "search_tickets": {Enabled: anthropic.Bool(true)},
        "get_ticket":     {Enabled: anthropic.Bool(true)},
    },
}},
```

The allowlist is the combination of the two settings, so you maintain only the names you want. The MCP connector is in beta: send this through `client.Beta.Messages.New` with `anthropic.AnthropicBetaMCPClient2025_11_20` in `Betas` and the server defined in `MCPServers`.